After switching a SQL-writing assistant to Claude Opus 5, a team sees replies arrive more slowly and use more tokens. The model keeps rechecking queries it has already confirmed. The prompt still ends with a line kept from the previous model:

```text
Before you finish, verify your answer against the table schema.
```

On Claude Opus 5, the fix is to delete that line and any similar self-check or verification instruction. This model verifies its work well without being asked, and an explicit request can lead to over-verification, meaning more checking than the task needs. The cost shows up as extra tokens and extra latency.

The advice is specific to Claude Opus 5. As a general technique for current Claude models, asking for a check against test criteria catches errors reliably, particularly in coding and math.